**Adding a service account or workspace to a workload identity in Rust**

A workload identity read from the environment by the Anthropic Rust SDK works without a service account ID or a workspace ID. It needs only the federation rule ID (`ANTHROPIC_FEDERATION_RULE_ID`), the organization ID (`ANTHROPIC_ORGANIZATION_ID`) and an identity token (`ANTHROPIC_IDENTITY_TOKEN_FILE` or `ANTHROPIC_IDENTITY_TOKEN`). A developer who does want those two extra IDs sent puts the service account in `ANTHROPIC_SERVICE_ACCOUNT_ID` and the workspace in `ANTHROPIC_WORKSPACE_ID`. The SDK sends each one that has been set, and leaving them out does not disqualify the workload identity.